# Choosing the right Datadog entry in Claude Tag

An admin who adds Datadog from the **Claude's connectors** tab in Claude Tag finds seven entries rather than one. The reason lies with Datadog: each of its sites has a separate API host, and a key works only against the site it belongs to. The deciding question is therefore which site the Datadog account is on.

| If the account is on | Select | API host |
| :- | :- | :- |
| US1 | **Datadog** | `api.datadoghq.com` |
| US3 | **Datadog (US3)** | `api.us3.datadoghq.com` |
| US5 | **Datadog (US5)** | `api.us5.datadoghq.com` |
| US1-FED | **Datadog (US1-FED)** | `api.ddog-gov.com` |
| EU | **Datadog (EU)** | `api.datadoghq.eu` |
| AP1 | **Datadog (AP1)** | `api.ap1.datadoghq.com` |
| AP2 | **Datadog (AP2)** | `api.ap2.datadoghq.com` |

The entry with no suffix deserves care. Plain **Datadog** is not a general-purpose choice. It stands for US1, which is Datadog's default site, and a key from another site won't work there. US1 and US1-FED also look alike in name while being different sites with different hosts.

The choice changes the host and leaves the form alone. Whichever entry is selected, the connect form asks for the same three things: **Claude's API key**, which is the API key from Datadog; **Claude's application key**, which is the Datadog Application key; and **Allowed websites**. The application key is optional in the form, though it should be added so that Claude can read metrics, monitors, and dashboards. **Allowed websites** is preset to the selected entry's API host, so picking **Datadog (AP2)** fills in `api.ap2.datadoghq.com`, and picking **Datadog (US5)** fills in `api.us5.datadoghq.com`.